"Respond to a compromised MCP tunnel" is the procedure that completes a leak response when more than a token is at risk. For a Claude Enterprise research preview tunnel bannered "This is a beta tunnel," follow it after the archive steps if a private key, cluster, or host could be exposed. Each of the three counts as one of its cases, and it also covers an Owner's account that could be exposed. With none of the three in doubt but an Owner's account at risk, secure the account and check each tunnel.